**What to print when a marketplace command fails**

When an operation in a distributed Claude Code slash command cannot complete, details about the environment help debug the issue. Four values are useful to show: the platform from `$(uname)`, the shell from `$SHELL`, the working directory from `$(pwd)`, and the command followed by its arguments through `$@`. The output ends by asking the user to pass these details along:

```markdown
This information helps debug the issue.

For support, include the above diagnostics.
```

This recommendation appears as "Helpful diagnostics" in `marketplace-considerations.md`, which belongs to the command-development skill in anthropics/claude-plugins-official.